**Speed from one model, higher intelligence from another**

A faster model that is partway through generating can consult a higher-intelligence model on the Claude API. The faster model in this arrangement is called the executor, and the model it consults is called the advisor. Your application writes no handler for the consultation, since it runs on Anthropic's infrastructure. The server tool that makes this possible is the advisor tool.